**Why parallel work in one folder can leave broken code**

Invalid or contradictory code can appear after several copies of Claude Code have worked simultaneously on one shared set of project files. The cause is a lack of awareness: each instance carries out its own task without knowing which edits the others are making, so their changes to a common file can collide. This pitfall is known as a file conflict, and it is the chief challenge of running Claude Code in parallel. Isolating each instance in its own copy of the project is the remedy.